**Is dreaming Opus-only? The example I copied uses `claude-opus-5-6`.**

No, four model families are covered. When you create a dream in Claude Managed Agents (a research-preview job that reorganizes a memory store), the `model` value decides which model runs the dreaming pipeline. It has to come from this list:

| Family | Supported model IDs |
| --- | --- |
| Fable | `claude-fable-5-2`, `claude-fable-5-1`, `claude-fable-5` |
| Opus | `claude-opus-5-6`, `claude-opus-5-5`, `claude-opus-5`, `claude-opus-4-8`, `claude-opus-4-7` |
| Sonnet | `claude-sonnet-5-6`, `claude-sonnet-5-5`, `claude-sonnet-5`, `claude-sonnet-4-6` |
| Haiku | `claude-haiku-5-5` |

That makes thirteen IDs. Haiku has a single supported version, and the only 4-series models are `claude-opus-4-8`, `claude-opus-4-7` and `claude-sonnet-4-6`. Pass the ID as a plain string in the create request.